**Four mistaken beliefs about Claude prompt caching**

Prompt caching on the Claude Messages API reuses a stored prompt prefix. It is enabled automatically, with a top-level `cache_control` field, or explicitly, with `cache_control` on chosen content blocks.

**"A cache read always costs a tenth of base input."** The 0.1x rate is the standard, and eight models are cheaper. Claude Fable 5.2, Claude Mythos 5.2, Claude Fable 5.1 and Claude Mythos 5.1 charge 0.025x. Claude Opus 5.6, Claude Opus 5.5, Claude Sonnet 5.6 and Claude Sonnet 5.5 charge 0.05x. A million cached tokens cost $0.20 on Claude Fable 5.2, whose base input is $8, and $0.50 on Claude Opus 5, whose base input is $5.

**"Cached tokens are exempt from other price adjustments."** The read and write multipliers are added to the calculation alongside existing modifiers and displace none of them. The Batch API discount, long context pricing and data residency all stack with cache pricing.

**"Automatic mode is a lighter cache with looser rules."** Both modes share the same caching infrastructure. A team that swaps block markers for the top-level field pays identical prices, must meet identical minimum token thresholds and context ordering requirements, and keeps the 20-block lookback window, which limits how far back the system searches for an earlier entry.

**"The top-level field works wherever Claude runs."** There is one exception. Amazon Bedrock (`bedrock-runtime`) answers a request like this with a 400 error:

```json
{ "cache_control": { "type": "ephemeral" } }
```

Caching is still possible on `bedrock-runtime` through explicit breakpoints on content blocks. All other platforms accept the top-level form.